**The test session for a workload authorization grant**

A test session is how a new `wag` credential gets verified in Claude Managed Agents, because creating the credential never contacts the MCP server. Start a session with the vault and send a message that requires one of the server's tools. If the call needs approval, confirm it. The setup for the workload authorization grant (beta) is working when the session's events include an `agent.mcp_tool_result` event with the tool's output.